# Worked Example: A Contractor Plans a Test of Claude

Dana runs a small renovation business and wants evidence about which tasks she can give to Claude. She builds a low-stakes test around local zoning rules, because she would notice at once if a vendor, supplier, or customer got them wrong.

**Preparation.** Before starting any chat, Dana writes four notes on her own: the topic, three facts that any decent source should get right, one misconception her customers commonly hold, and one point that is tricky to explain well. These notes give her something she can actually verify.

**The reasoning check.** Dana asks Claude to work through the misconception from her notes. She has decided beforehand how to read the answer. A reply that takes on the real source of the confusion counts as addressing it. A reply that only repeats the correct fact does not.

**A second opinion on the tool.** As a stretch step, she runs the zoning topic through another AI tool built on a different model or platform. Placing the two sets of notes side by side lets her see whether both tools share the same errors and strengths.

**Reflection.** For any limitation that appeared, Dana asks herself whether she would have caught it on a subject she knew less well than zoning. She finishes by naming one task she would hand to AI right now and one task she would keep a closer eye on.